**Q: Does Anthropic's human-agent teams course boil down to a few principles? I want something short for a slide.**

Yes. Claude Academy's course "Building Effective Human-Agent Teams" names four principles of healthy human-agent teams, meaning teams in which people and AI agents work together as teammates:

1. Clear roles
2. A written north star
3. Gradual release
4. The right information access

For your slide, note that the north star is a clear goal that everyone can point to, and the course specifies that it be written down. Clear roles cover the agents as well as the people. Applying all four principles is one of the stated learning goals of the course's organizational checklist lesson.